Network delay, how much that delay varies, lost data packets and the rate of data transfer describe the network side of a Zoom session; they appear as latency, jitter, packet loss and bitrate. Three more figures cover video and the client: resolution, frame rate (video FPS) and client CPU usage. Together these seven make up the quality metrics of Zoom's Quality of Service Subscription (QSS), according to the QSS monitoring guide in the partner-built Zoom plugin for Claude.